Ingrid's document-archive server answers "something went wrong" whenever a client can't send it files. She wants the refusal to state exactly what was lacking, in a form that Claude expects.

For file transfers (the experimental MCP extension `io.modelcontextprotocol/files`), that refusal is error `-32021`, returned when a call doesn't declare a capability that the tool needs. The error names what is missing in `data.requiredCapabilities`. On a call of MCP revision 2026-07-28, Ingrid sends it as a JSON body with HTTP status `400`. This example reports missing `upload` support and omits `jsonrpc` and `id`:

```json
{
  "error": {
    "code": -32021,
    "message": "This app can't send files to this connector, so the tool didn't run.",
    "data": {
      "requiredCapabilities": {
        "extensions": { "io.modelcontextprotocol/files": { "upload": {} } }
      }
    }
  }
}
```